**Q: In the Protiviti survey that Anthropic's Code Modernization Playbook cites, financial services reported a higher technical debt figure than biotech, right?**

It was the other way around. In the Protiviti survey cited in Anthropic's Code Modernization Playbook, 82% of biotechnology organizations cited technical debt as a blocker to new feature development, compared with 78% of financial services organizations. Those are the two industries for which the playbook gives separate numbers. It calls these industry figures "much more stark" than the survey's overall result, in which nearly 70% of organizations cited technical debt as a primary inhibitor of their ability to innovate.